Glucose readings, spikes, a glucose summary, daily stats, trends and Zones each have a matching tool name that Claude can work with when a user's Levels account data is brought into a chat:

```
get_glucose_readings
get_glucose_spikes
get_glucose_summary
get_day_stats
get_trends
get_zones
```

These six tools are part of the Levels connector in the Claude marketplace. Levels is a service that connects a continuous glucose monitor, food logs and lab results.